**What goes in `issuer_url` for GitHub Actions? My guess was our repository's address.**

The repository isn't the issuer. For Workload Identity Federation (WIF) on Claude Platform, GitHub Actions is registered with the issuer URL `https://token.actions.githubusercontent.com` and JWKS discovery, which lets Anthropic find the signing keys through the provider's OpenID configuration. In the Python SDK, with an `org:admin` access token:

```python
import anthropic

client = anthropic.Anthropic()

issuer = client.organization.federation.issuers.create(
    name="github-actions",
    issuer_url="https://token.actions.githubusercontent.com",
    jwks={"type": "discovery"},
)
print(issuer.id, issuer.name, issuer.issuer_url)
```

The returned issuer exposes `id` (an `fdis_...` value), `name`, and `issuer_url`. Your repository comes in afterward, in the match conditions of a federation rule that references this issuer, such as a `subject_prefix` of `repo:my-org/my-repo:ref:refs/heads/main`.